The operations director of a law firm is looking for software that carries a complicated matter from the first plan through to completion, beyond helping with a single step. Legora is presented as that kind of product. Anthropic's Problem Solvers page describes it as the AI-native operating system where legal teams can autonomously plan, execute, review and complete complex legal work end-to-end.

Those four verbs set out the scope that the page claims for Legora: planning the work, carrying it out, reviewing it and finishing it. The company's co-founder and CEO is Max Junestrand, who says that interpreting law is one of the oldest jobs in the world. The page describes him as approaching that role with responsibility.